Amara is building an AI agent to help her company's finance team, but it answers as if it knew nothing about the business, because the relevant records sit in many separate applications. She asks how an agent could be given that background.

Celigo's listing in the Claude marketplace addresses this. It says the Celigo connector exposes Celigo's connectivity and composite services, backed by hundreds of connectors, "to give agents real business context for the problems they solve." The reasoning, as Celigo presents it, is that its integrator.io platform supplies links to many apps, and the connector makes those links available to agents. Amara would add the Celigo connector through the listing's "Add to Claude" link; its tools include list_connections and list_ai_agents.